Diego has always run Claude Code with an API key. He wants to hand GitHub tasks to remote sessions, but he isn't sure how he is signed in or which commands come first.

Connecting GitHub for Claude Code cloud sessions from the terminal takes three steps. In his shell, he authenticates the GitHub CLI if he hasn't already:

```bash
gh auth login
```

Next, in the Claude Code CLI, he runs `/login` and signs in with his claude.ai account. His API key doesn't count for this. Running `/status` settles the question: the **Login method** row must show a claude.ai account, and if it already does, he skips `/login`.

Finally he runs the command below and confirms the prompt to send his `gh` token to his Claude account.

```text
/web-setup
```

On Team and Enterprise plans, an Owner must have turned on Quick setup.